After a client sells a boat and deposits the proceeds, her advisor needs to note why the accounts are being adjusted now. The Rebalance Rationale Memo template in the Claude for Financial Advisors plugin, made by Anthropic, handles this under Trigger for Action with five checkboxes:

```
- [ ] Allocation drift beyond IPS bands
- [ ] Cash to deploy / withdrawal to fund
- [ ] Tax-loss harvesting opportunity
- [ ] Model change / strategy update
- [ ] Client-directed request
```

IPS bands are the allocation ranges in the client's investment policy statement. The boat proceeds match the second box, cash to deploy. Below the checkboxes, a Details line records what drifted, by how much, and why, with market movement and flows given as example causes. Here the advisor would expect that line to point to the new deposit as a flow.